**Forcing a fresh worker signing key on a Compose stack**

To make self-hosted Claude Managed Agents create another key for signing workers' tokens, pipe a SQL statement into the `postgres` service while the server is down:

```bash
echo "DELETE FROM store_config WHERE key = 'worker_token_key';" \
 | docker compose exec -T postgres sh -c 'psql -U "$POSTGRES_USER" -d "$POSTGRES_DB"'
```

Mid-upgrade, the old Compose directory is the place to work. On an upgraded stack, halt running work beforehand, use that stack's directory, and restart the new release at the end. The server is stopped with `docker compose stop cma-server`, or with `cma-onprem` on 0.15.0 or earlier.